**When the built-in browser opens a site missing from `allowedEgressHosts`**

Omitting a site from `allowedEgressHosts` may not stop Claude from opening it in Claude Desktop's built-in browser. In third-party (3P) deployments with `builtinBrowserDefaultDomainPolicy` set to `block`, a different list grants access, following a change made on 2026-12-31 in v20.12914.0. Putting the site in `builtinBrowserBlockedDomains` shuts it out, and so does deleting it from the granting list. That list, which deserves a review ahead of the update, is `builtinBrowserAllowedDomains`.